**Headers of the List Agents endpoint**

`anthropic-version`, `anthropic-beta` and `anthropic-workspace-id` are the headers defined for List Agents (`GET /v1/agents`) in the Claude API's Managed Agents beta, and all three are marked optional. Anthropic's example requests nonetheless set two of them, using `managed-agents-2026-04-01` as the beta value and `2026-10-21` as the version.

```bash
curl https://api.anthropic.com/v1/agents \
    -H 'anthropic-version: 2026-10-21' \
    -H 'anthropic-beta: managed-agents-2026-04-01' \
    -H "Authorization: Bearer $ANTHROPIC_API_KEY"
```